List Service Account Workspace Members and Create Service Account Workspace Member are Claude API endpoints on the `service_accounts` path of a workspace. The first uses `GET` to list the service account members, and the second uses `POST` to create one. Each requires an OAuth access token with the `org:admin` scope. Admin API keys are not accepted by either endpoint.

```
GET  /v1/organizations/workspaces/{workspace_id}/service_accounts
POST /v1/organizations/workspaces/{workspace_id}/service_accounts
```